**An identity provider that asks which application is calling**

At an electric utility, an outage summary agent runs on a self-hosted Claude Managed Agents server. The server uses the `oauth_exchange` credential supplier: it gets an assertion (a signed statement, usually a JWT) from a callback and trades it for a model gateway token. The utility's identity provider turns the trade down because the request names no client application.

The cause is the default request. The `exchange` block names your OAuth token endpoint, and the server sends that endpoint only `grant_type` and the assertion unless you add more:

```yaml
exchange:
  token_url: "https://login.example.com/oauth2/token"
  grant_type: "urn:ietf:params:oauth:grant-type:jwt-bearer"
```

Four further fields can go in `exchange` when the endpoint requires them: `client_id`, `scope`, `params`, and `auth`. The utility's developer adds `client_id` to this block in the settings file, along with whichever of the other three the provider demands, and restarts the servers.